Version 1.64.0 of the Anthropic Ruby SDK came out on 2026-08-19 and marked the Files API and the Skills API as generally available (GA). It also added two toolsets, one for computer use and one for browser use. The non-beta resources are `client.files` and `client.skills`, and version 1.67.0 (2026-08-27) later changed `client.beta.files` and `client.beta.skills` to return the same shapes.